Keeping trial participants unidentifiable in a study database means replacing identities with unique subject ID numbers and leaving out names, addresses, medical record numbers and birth dates, with age stored instead. The key from ID to person, called the site master log, is locked away separately. Paper records go in locked cabinets, and electronic ones on encrypted servers with password protection. The sponsor's routine data feed is encrypted and free of Protected Health Information, while secure methods carry identifiable data such as that needed for serious adverse event (SAE) reports. The clinical-trial-protocol skill in Anthropic's anthropics/healthcare GitHub repository prescribes these safeguards.